**Chart reviews in minutes**

Reviews of patient charts that once took extensive manual abstraction now finish in minutes. Alongside that speedup, patients are identified who would benefit from one of three things: medication optimization, therapeutic intervention or further discussion. Anthropic lists these as results achieved with Claude by the University of Texas System and Qualified Health, the healthcare AI company whose platform was built with Claude Sonnet 4.5.